**Do I really need a container to improve Claude Fable 5.1's chart reading?**

*Small project here. Standing up a container with image libraries just to read some dense charts feels like overkill, and I had the impression it was that or nothing.*

There is a lighter option. When a container is too much overhead, giving Claude Fable 5.1 only an image-cropping tool also helps. Such a tool returns a selected region of the image, cropped and enlarged, so the model can look closely at particular details. The fuller arrangement, an agent with a container holding the raw images or videos plus libraries such as PIL and OpenCV, is still the route to the full benefit.